**The header of my Enterprise Frontier Safeguards storage setup file mentions a different AWS region from the one I typed in. Which one wins?**

Yours does. When you set up customer-owned storage on Amazon S3 for Enterprise Frontier Safeguards (beta), every resource belongs in the region that you entered in the Claude Console's **Connect storage** dialog. If you entered `eu-west-1` and the header names some other region, create everything in `eu-west-1`. A bucket's region can't be changed later, so get this right the first time.

Also check which file you're holding. For a new bucket, the only file to run is the one that the dialog hands you. It creates seven IAM roles, which give Anthropic its access to the bucket.